**Q: My eval reuses one working directory and one database across all tasks to save setup time. That's harmless, right?**

Not according to the audit checklist in Anthropic's eval-audit-and-sweep skill, part of the "Picking the Right Model" workshop. It says every trial should begin in a fresh, isolated environment. Nothing from a previous trial or task should remain: no files, database rows, git history, environment variables or cached results. Shared state causes three problems. Side effects from one task can leak into another task's score, an agent can read hints that an earlier run left behind, and results come to depend on the order in which things execute. The checklist has Claude read the setup and teardown code to check this.